Temperature, as a text generation parameter, determines how random a language model's predictions are. Adjusting it lets users encourage the model to explore word choices and sequences that are rare, uncommon, or surprising, rather than selecting only the most likely predictions. Higher settings lead to more creative and diverse output, while lower ones lead to more conservative output. The concept is not unique to Claude.